Two routes can undo a faulty write to a Claude organization's IP allowlist made through the beta Admin API, with Anthropic support as the fallback when both fail. One is a corrective write, using a credential that can replace the list, from an address that survived the mistake. The other is the settings page, which admins or owners reach either from listed addresses only (`listed_addresses_only`) or from any address when the page is available to the organization (`any_address`, to be tested from outside the list beforehand). While the allowlist is on, the applicable value is in `enforcement.admin_access.type`.